**Decision guide: default encryption or CMEK for Claude?**

An organization using Claude may have two options for encryption: the default encryption that Anthropic provides, or a customer-managed encryption key (CMEK), which is a key the organization provisions itself and Anthropic uses to encrypt certain data in Claude. Four questions help settle the choice.

**1. Is the option open to you?** CMEK is available to eligible organizations on Enterprise plans and on the Claude Platform. Both parts count: the organization has to be on one of those offerings, and it has to be eligible.

**2. Do you have to switch?** No. CMEK is optional. An organization chooses to enable it in place of Anthropic's default encryption, and one that does not enable it stays with the default.

**3. Do you want to control the key yourselves?** This is the main reason to choose CMEK. While Anthropic uses the key to encrypt the organization's data, the organization keeps full control of that key.

**4. Can your team accept the changes?** Enabling CMEK has side effects. Some things in Claude are disabled or behave differently, and the feature has limitations. The "Customer-managed encryption keys" page in the Claude API Docs describes what is encrypted, what is disabled or changed, and what the limitations are. Compare those details with the ways your team uses Claude before deciding.

If you are eligible, want control of the key, and can work within the limitations, the same page has a setup guide for each cloud provider. Otherwise, Anthropic's default encryption remains the alternative.